**I just found VillageSQL Skills in the Claude marketplace. Is it a single extension-building skill, or is there more inside?**

There is more inside. VillageSQL Skills, the plugin for VillageSQL (MySQL with extensions), bundles three skills: vsql-docs, which answers questions from the published VillageSQL documentation; vsql-extension-builder, which builds and ports extensions; and vsql-install-server, which gets a server working on your machine. Alongside those skills, the plugin includes a component named Villagesql Docs that connects to villagesql.com. The marketplace slug is vsql-extension-builder, the same as one of the three skills, but the plugin itself covers all three.